`getAudioHelper()`, `getVideoHelper()`, `getUserHelper()`, `getShareHelper()`, `getRecordingHelper()`, `getChatHelper()` and `getCmdChannel()` are the core feature accessors on `IZoomVideoSDK`, the main interface of the Zoom Video SDK for Windows. Each returns a pointer to an object for one feature area. Six of them return helper types, while `getCmdChannel()` returns `IZoomVideoSDKCmdChannel*`, as listed in the Zoom plugin's Windows API reference in anthropics/knowledge-work-plugins.

```cpp
virtual IZoomVideoSDKAudioHelper* getAudioHelper() = 0;
virtual IZoomVideoSDKVideoHelper* getVideoHelper() = 0;
virtual IZoomVideoSDKUserHelper* getUserHelper() = 0;
virtual IZoomVideoSDKShareHelper* getShareHelper() = 0;
virtual IZoomVideoSDKRecordingHelper* getRecordingHelper() = 0;
virtual IZoomVideoSDKChatHelper* getChatHelper() = 0;
virtual IZoomVideoSDKCmdChannel* getCmdChannel() = 0;
```